**Q: I keep a personal slash command out of git by listing it in .gitignore. I assumed that hides it from Claude Code too. Doesn't it?**

Not since October 2025. Claude Code 2.0.28 (October 27, 2025) changed discovery so that it no longer respects .gitignore for three kinds of customization: custom slash commands, subagents and output styles. A .gitignore entry therefore stopped being a reason for Claude Code to skip your command. The change works in both directions. It suits people who keep personal commands uncommitted yet want them available, but anyone who used .gitignore to hide a command, subagent or output style from Claude Code could no longer rely on it after that release.